**Latency is outside an accuracy-and-cost eval**

Latency, the time that a response takes, is not measured by an eval that scores Claude models on accuracy and on cost per completed task (the run's total cost divided by the tasks completed). It needs its own measurement when users wait for the answers. In that case, time each Claude model's responses on your own cases, in the same way that you scored the models on those cases.